**Which system prompt an unrecognized model name gets**

A model name that Claude Code doesn't recognize receives the shorter of its system prompts, and since release 2.1.330 this is true even when the name contains "sonnet" or "haiku". Those names are now handled the same way as other unrecognized ones. Anyone who wants the full system prompt for all models sets one environment variable:

```bash
CLAUDE_CODE_SIMPLE_SYSTEM_PROMPT=0
```